The `scope` field of a Developer API key, as the Claude Admin API returns it, carries the ID of the workspace that the key is scoped to. For a key scoped to the default workspace, the field holds the default workspace's ID. This value can be matched against the ID in `anthropic-workspace-id`, the Claude API response header that names the workspace a request's API key or access token resolved to.